**Q: QuickBooks P&L summary returns `totalExpenses`. Safe to compute margin from that for the weekly growth brief?**

No. The marketing-monday skill in Anthropic's Small Business plugin warns Claude not to read expenses or margin from the QuickBooks profit and loss (P&L) summary. The summary's `totalExpenses` value can be zero even when the report contains real expense rows, so a margin built on it can be wrong. The skill's instruction is to total the rows themselves, or to total `monthlyBreakdown`, and use that result. The plugin documents this problem as Trap 2 in its shared file `shared/quickbooks-report-traps.md`, which the marketing-monday skill cites alongside the warning.